Who runs the agentic loop decides how a TypeScript driver for Claude's browser toolset (beta) is listed among the tools. When the Anthropic SDK's tool runner handles it, write `client.beta.messages.toolRunner({ ..., tools: [browser] })` with the driver object as is. When you write the loop yourself, each request carries the result of `toJSON()`:

```typescript
const response = await client.beta.messages.create({
  model: "claude-opus-5-6",
  max_tokens: 1024,
  tools: [browser.toJSON()],
  messages
});
```

A Python developer passes `tools=[browser]` whichever way the loop is run.